A contractor who maintained Priya's notification service has left the team, and he had access to the secret that signs the event deliveries her service receives. Priya, the organization's administrator, wants that value replaced and the old one dead at once.

The Claude API has an endpoint for this, Regenerate Organization Webhook Endpoint Signing Secret. A signing secret is the value that webhook deliveries are signed with. Priya calls:

```
POST /v1/organizations/webhooks/{webhook_endpoint_id}/regenerate_signing_secret
```

The call replaces the endpoint's signing secret, and the old secret stops working immediately, so the contractor's copy is useless from that moment. The new secret appears only in the response to this call. Organization webhook endpoints are in beta: the request needs the header `anthropic-beta: webhooks-2026-10-07`, Anthropic must have turned the feature on for her organization, and organizations with HIPAA readiness enabled cannot use it.